**Reference: in-meeting events from the Zoom Meeting SDK**

Once a user has joined a meeting in the browser, the Zoom Meeting SDK delivers events to handlers registered with `ZoomMtg.inMeetingServiceListener()`. The Pattern 3 example in "Retrieve Meeting Details and Subscribe to Events", a guide in the partner-built Zoom plugin at anthropics/knowledge-work-plugins, registers seven of them. Each registration takes an event name and a callback:

```javascript
ZoomMtg.inMeetingServiceListener('onActiveSpeaker', (data) => {
  // data: [{ userId, userName }]
  // Update UI: highlight speaker
});
```

| Event | What it reports |
|---|---|
| `onUserJoin` | A user joined |
| `onUserLeave` | A user left |
| `onActiveSpeaker` | Active speaker detection |
| `onMeetingStatus` | Meeting status changes |
| `onReceiveChatMsg` | Chat messages |
| `onRecordingChange` | Recording status |
| `onUserUpdate` | Audio/video state changes, such as muted or video off |

The example's comments document the data for three of these events. For `onUserJoin`, the data carries `userId` and `userName`, read as `data.userId` and `data.userName`. For `onActiveSpeaker`, the data is an array whose items have the shape `{ userId, userName }`. For `onMeetingStatus`, four numeric codes apply: 1 means connecting, 2 means connected, 3 means disconnected and 4 means reconnecting.

According to the guide, Meeting SDK events fall into the categories of participant, audio/video, chat and recording, and their use case is in-meeting UI updates. The guide describes Zoom webhooks and WebSockets, its server-side event options, differently: they carry meeting lifecycle and participant events and serve backend processing.